**total newbie question: our plugin lives in a repo that feeds the marketplace. where do i upload the fixed files?**

Nowhere, as it happens. For a plugin in a marketplace synchronized from Git, you change the files in the repository, and the next synchronization stores the new version. If you don't want to wait, someone who manages the marketplace can start a synchronization in claude.ai. The Plugins API cannot start one.

While you're editing, look for paths that differ only in letter case, such as `Read.md` and `read.md`. That clash can occur in a Git-synchronized plugin and causes the content scan to end `errored` with `scan_invalid_archive`. Renaming one of the two files fixes it.